# Review comments on an Inference hooks server proposal

A developer at a Claude Enterprise organization proposed an AI security server, the HTTPS service that Inference hooks call for allow or deny verdicts on governed Claude requests. The reviewer quoted four lines and commented on each.

> "Anthropic's calls will be signed from the start."

Signing depends on a step you haven't listed. Anthropic delivers the conversation transcript to our configured endpoint as an HTTPS `POST`, and those requests carry a Standard Webhooks signature only after the organization has generated its signing secret. Add that step, then verify signatures to confirm the origin.

> "Each deny reason ends with help desk instructions."

That duplicates text. The user's blocked-by-policy message is built from our verdict's `deny_reason` followed by a standing message the administrators configure. Contact details fit in the standing message. If none is configured, a built-in default points users to the administrators.

> "We can read denied prompts later from the hooks system."

It doesn't have them. Denials are recorded in the organization's Activity Feed, but Inference hooks store only configuration and activity metadata such as verdicts, timestamps and request identifiers. Prompt and response content is kept by the Claude product under its own retention rules, hooks or no hooks. On claude.ai, a blocked message stays in its conversation.

> "During a long outage, every request keeps hitting our endpoint."

Sustained failures that are attributable to our server trip a circuit breaker. Anthropic then quits contacting us and applies the organization's failure handling setting, which either blocks requests or allows them uninspected, to all requests. The breaker can reset by itself when we return verdicts again, so the runbook should cover both the trip and the reset.